**`TeammateIdle`, `TaskCompleted` and `Task(agent_type)`**

`TeammateIdle` and `TaskCompleted` are hook events for multi-agent workflows, added in Claude Code 2.1.33. `Task(agent_type)` is a syntax supported from the same release. Written in an agent's "tools" frontmatter, it restricts which sub-agents can be spawned, with `agent_type` standing for the type of sub-agent:

```yaml
tools: Task(agent_type)
```